**`its permission check expired before it ran`**

In full, this Claude Code refusal reads `its permission check expired before it ran (too many concurrent file operations). Retry.` It means the record of the path's approval was evicted while many file operations were happening at once, before the tool got to use it. The refused operation doesn't run, and a retry triggers a fresh permission check.